**Case notes: a call blitz on ICP accounts in the Common Room plugin**

Suppose a seller tells Claude to run a call blitz on high-intent contacts at ICP accounts. The request shows when Common Room's contact-actions skill needs company context and how it reads a seller's wording.

**Company context.** The skill defines this as what the user's company sells and who it sells to, known as its ICP. A plain lookup doesn't load it, while a step involving fit, ICP or positioning does, so it is needed here. The order of lookup is fixed: `Me.company` first, for the name, domains and summary; if that is empty, the company's Organization record, then a web search; and finally a question to the user, asked once per session.

**Phrases as filters.** "At ICP accounts" turns into organization filters for that ICP. "High intent" can rest on lead score percentile, intent topics or the workspace's intent score. Had the seller said "attended the webinar", the filter would use activity type and date, or the segment the list was saved to, and "visited the pricing page this week" would mean web visits to /pricing in the last 7 days. A vaguer phrase like "engaged contacts" requires Claude to propose a concrete filter and confirm it.

**The action.** Loading a dialer call list uses add_to_call_list, which sends no messages. If the seller wanted these contacts created or updated in the CRM instead, export_to_crm would apply. It also sends nothing, but it overwrites fields on existing records. The same export action can add people to Outreach as prospects without placing them in a sequence.